Two veterinary technicians have saved some money to start a company, and they disagree about what their first months should accomplish. One wants a product to show people. The other wants proof that clinics need it.

Anthropic's Founder's Playbook for AI-native startups sides with the second. In the Idea stage, the opening phase of a startup, it says the founder's main goal is research-oriented validation. The term means assembling solid evidence on two points: that a real problem exists, and that the proposed solution effectively addresses it. Both are needed, so proving that clinics have a problem is only half of the job.

The timing matters as well. The Playbook places this evidence gathering before the founders commit resources to building. For the two technicians, the savings go toward development only after they can show the problem is real and their solution fits it.